# Briefing: Salesloft on the Claude marketplace

**What it is.** Salesloft has a listing on the Claude marketplace at claude.com/marketplace/plugins/salesloft. The listing's tagline is "Query live data about deals, engagement, and pipeline", and the page carries an "Add to Claude" link. The integration gives a user access to their live Salesloft data directly inside Claude.

**What a user can ask.** The listing names five subjects that users can ask Claude about:

- deals
- accounts
- contacts
- conversations
- pipeline status

**Where the answers come from.** According to the listing, answers are grounded in three kinds of material: real engagement data, call transcripts and deal activity. The subjects and the grounding are separate lists. The first says what a question can be about, and the second says what the listing claims the answer rests on.

**How access is limited.** The listing states that the integration is secured by two mechanisms. One is OAuth 2.0, an authorization protocol. The other is role-scoped permissions, meaning permissions tied to a user's role. The purpose given for this security, in the listing's own words, is "so you only see your own data." These security statements are the marketplace listing's own description of the Salesloft integration.